The research group that Amara supports loads very long manuscripts into Claude Desktop, and she keeps sending reminders telling people to choose the larger context size before they begin. As the administrator of their machines, she would rather make that the starting point for everyone.

Claude Desktop v1.28929.0 (2026-08-11) added a managed configuration key for this: `modelPrefer1mContext`, a boolean described as "Default to 1M context". Amara uses that name when she deploys through MDM, by plist or registry. If she uses a local configuration file or bootstrap remote configuration instead, the name changes to `prefer1mContext` inside the `models` object:

```json
{
  "models": {
    "prefer1mContext": true
  }
}
```

Because the key first shipped in v1.28929.0, she confirms that the group's installs are on that release or a later one.